**Q: My agent in the Agent SDK Workshop keeps recalling things from my earlier runs. I restarted it, so shouldn't it have forgotten? How do I wipe the slate?**

Restarting is not enough once memory is on. In the Agent SDK Workshop, which teaches the Claude Agent SDK for Python, the guided demo's `ENABLE_MEMORY` switch is designed to make the agent remember across restarts. To get a fresh start, use the reset command:

```bash
./workshop reset
```

This clears all memory files in the workshop. Because it clears all of them, run it when you are ready to discard everything that the agent has saved. The Windows form is `python workshop reset`.